A platform engineer at a logistics company has written a script that looks up files Claude created in chats. The script receives names and sizes, but he needs the actual documents saved to a folder, and nothing he has fetched so far contains them.

His script has been calling the metadata endpoint of the Claude Compliance API, which describes a file without delivering it. The bytes come from a second endpoint, "Download a Claude-generated file," whose path is the same with `/content` added:

```
GET /v1/compliance/apps/chats/generated-files/{claude_gen_file_id}/content
```

This request downloads the binary content of a file the assistant created via tool use. He fills in `{claude_gen_file_id}` with the same generated-file ID he used for the metadata lookup and writes the binary response to the folder.